Musicians in an orchestra's rehearsal-chat Slack channel would rather not have Claude there. The orchestra's developer plans to switch Claude off in the channel, delete the channel's record, and consider the matter closed.

That plan can backfire. After removal from Claude Tag, a channel holds no settings of its own, including the "off" just set. It inherits whether Claude is on, for example from its Slack workspace, and removal leaves that inherited value as it was. When the inherited value is off, Claude remains off in the channel. When it is on, Claude answers the next time someone mentions it.

For the rehearsal chat, the right move is to change the channel's settings to turn Claude off and keep the channel. The Claude Tag API is in beta and limited to Claude Enterprise organizations.